**Admin additions in Anthropic TypeScript SDK 1.19.0**

Connectors, Connector Requests and Connector Request Blocks are three resources that version 1.19.0 of the Anthropic TypeScript SDK added to the Admin API on 2026-12-09. The IP allowlist also became reachable from the SDK in that version, with support for two operations: reading it and replacing it. Claude Tag Bundles received endpoints for their repositories and their plugins.